An IT lead at a logistics firm keeps a spreadsheet in which he notes by hand who joined or left the company's Claude organization. It is always out of date, and he wants the real history for the past few months.

In a Claude Enterprise organization, the audit log export gives him that history. He needs to be an Organization Owner or the Primary Owner. He goes to Organization settings > Data and Privacy and clicks the "Export logs" button. Claude then aggregates all of the organization's audit logs from the past 180 days.

The button can't be used if the organization uses customer-managed encryption keys. Organizations that run Claude Desktop on a third-party provider and manage it from the Enterprise Admin Console have no Data and Privacy page and export from the Telemetry & updates page under Desktop 3P.